Marta runs platform operations at a logistics company. She has been asked to host the service that signs developers in to Claude Code, and she wonders whether it needs a special cluster with persistent disks and its own runbook.

The service is the Claude apps gateway, and it needs nothing exotic. The gateway is a single stateless Linux binary, and it coordinates through Postgres, so Marta can roll it out with the pattern she already uses for her other stateless services.

Placement matters more than packaging. She should keep the gateway inside the company network, at a spot where developers can reach it over HTTPS and where the gateway can reach the identity provider (IdP), the system that authenticates her users. She should also handle the Claude apps gateway with the care she gives any service that holds a production credential.